A math-tutoring company wants Claude Fable 5.1 to write practice problems, and a colleague needs click-by-click instructions. The organization has legacy zero data retention (Legacy ZDR). Claude Fable 5.1 is a Covered Model, which requires 30-day retention unless the organization qualifies otherwise, so the plan is to enable retention for one workspace:

1. In the Claude Console, open `platform.claude.com/data-controls/retention`.
2. Choose the workspace from the dropdown menu at the top.
3. Select **Standard data retention** (named **Anthropic managed** in some organizations) and click **Save**.
4. Review and accept the data retention terms in the confirmation dialog. Retention turns on only after acceptance.

The setting covers that workspace's requests to every model. Any organization whose Business Associate Agreement (BAA) covers protected health information (PHI) only under ZDR must not send PHI through a workspace with 30-day retention.